**Permission modes in Claude Code**

An agent that edits files and runs commands needs a rule for when to stop and ask. In Claude Code, that rule is the permission mode: it determines which actions Claude may take during a session without first asking you.

Two modes show the range of the idea. Manual mode keeps you as the reviewer. Before most actions that edit files, run shell commands, or reach the network, Claude Code pauses for your approval. On your computer, the things that go through unprompted are file reads inside your working directories and actions such as starting a subagent. Its config value is `default`, and it suits sensitive work and code you don't know well.

Auto mode, with the config value `auto`, hands the review to a classifier model, which evaluates actions in your place. Everything runs with background safety checks, which makes this mode a good fit for long tasks and for cutting down prompt fatigue. A short list of actions is still not auto-approved in any mode.

Which mode you start in depends on your version. From Claude Code v2.1.283 onward, auto mode is the built-in starting mode for interactive terminal sessions and VS Code sessions. Versions before that start in auto mode by built-in default only on the Pro, Max, Ultra, and Team plans. The surface you use and your settings can change the starting mode.

The starting mode isn't a commitment, because a running session can move to another mode at any time. The control differs by surface:

- In the CLI, press Shift+Tab.
- In VS Code, use the mode indicator.
- In Desktop, use the mode selector.